# Review notes on a team's Claude Code cheat sheet

A teammate drafted tips about slash commands in Claude Code. Four lines needed correction.

**Draft: "The first entry in the `/` menu is always highlighted."**
The top suggestion is highlighted conditionally. In Claude Code v2.1.236 or later, the typed letters have to match a command's name or alias, starting at the beginning of the name or at a word inside it, with `:`, `_`, and `-` disregarded. Without such a match there is no highlight. State the version on the sheet, because these rules require it.

**Draft: "If `/new` highlights `/clear`, the menu is confused."**
That behavior is correct. `/clear` has `/new` as an alias, meaning a second name for the same command, and highlighting in v2.1.236 or later considers aliases as well as names.

**Draft: "Type the first few letters of any command to find it."**
Hidden commands are the exception. No fragment of `/heapdump`, for instance, brings it into the menu. When the fragment matches nothing visible, Claude Code answers with `No commands match "/name"`, which is also what it shows for any other input that has no match. A reader could wrongly conclude from that message that the command doesn't exist or isn't permitted, so the sheet should give hidden commands by their full names.

**Draft: "MCP servers have no effect on the command list."**
MCP (Model Context Protocol) servers can expose prompts, and Claude Code presents those prompts as commands. An unfamiliar command may therefore be a prompt supplied by an MCP server.